An account coordinator remembers a client onboarding call on Zoom in early March 2026. He wants its materials and may cancel or move it afterward.

The zoom-mcp skill in the Zoom plugin for Claude, part of Anthropic's knowledge-work-plugins repository, shows a three-step example that starts in Zoom MCP and ends in the REST API:

```text
1. search_meetings
   q: "client onboarding"
   from: "2026-03-01"
   to: "2026-03-06"

2. get_meeting_assets
   meetingId: "MEETING_ID_OR_UUID"

3. If the user then wants to reschedule or delete the meeting,
   route to zoom-rest-api and perform the CRUD operation there.
```

`search_meetings` takes the query `q` and `from`/`to` dates written as YYYY-MM-DD. `get_meeting_assets` takes a `meetingId`, either a meeting ID or a UUID. The third step is conditional: CRUD (create, read, update, delete) work goes to the `zoom-rest-api` skill only if he asks to reschedule or delete, because Zoom MCP currently lacks deterministic tools for that.